**What are "Matryoshka" embeddings? I saw the term while picking a Voyage AI model for a repository search tool that Claude will use, and I'd like smaller vectors from the start.**

Matryoshka learning produces embeddings that hold coarse-to-fine representations inside a single vector. Voyage AI models that support multiple output dimensions generate this kind of embedding; `voyage-code-4` is one, with 1024 dimensions by default and 256, 512 or 2048 as options.

As you haven't indexed anything yet, ask the API for the shorter size directly by passing `output_dimension`. This Python example uses the `voyageai` package:

```python
import voyageai

vo = voyageai.Client()
result = vo.embed(
    ["def add(a, b): return a + b"],
    model="voyage-code-4",
    input_type="document",
    output_dimension=256,
)
```

Vectors already stored can instead be truncated to their leading dimensions and normalized again.